An agent that plans a film production's shooting schedule works through hundreds of steps on Claude Opus 5.6. To keep location permits and actor availability fresh, the old harness periodically wrote those facts as the start of Claude's next reply. That is prefill, and Claude 4.6 and later models and Claude Mythos Preview reject it on the last assistant turn with a 400 error.

Refreshing or injecting context this way is called context hydration, and a complex agentic system has two prefill-free places to do it. The first is tools that contain the context. The developer builds one that returns the permits and availability, then exposes it, or encourages Claude to use it, according to a heuristic such as the number of turns.

The second is context compaction. The harness can inject the same production facts at the point where the conversation's context is compacted.